**Why managed grants were withheld**

When managed `allow` rules or `additionalDirectories` stop applying in Claude Code v2.1.282 or later, check the report, which names any withheld grants and the broken list behind them. Claude Code holds those grants back so that they can't take effect while the limits written next to them are missing, and the cause is a `deny` or `ask` list in `permissions` that is entirely unreadable. Inside `autoMode`, withheld `allow` and `environment` values trace to a `soft_deny` or `hard_deny` list that either can't be read or had an invalid entry removed.